Suppose a server installed on many employees' laptops proves vulnerable, or the SDK it was built on does. Administrators first need its locations, which the inventory of client configurations supplies. While work continues, a block at the firewall or proxy stops its outbound traffic. Each credential that a client config handed to it gets rotated, and the approved channel delivers the repaired version, pinned. Organizations that run local Model Context Protocol (MCP) servers should prepare this sequence in advance as their fleet incident plan.